The deal-screening skill in Anthropic's anthropics/financial-services repository sets an expectation about pace. The first of its "Important Notes" reads: "Speed matters — screening should take minutes, not hours". This fits the rest of the skill, which is described as a way to quickly screen inbound deal flow against a fund's investment criteria and which limits its final output to a memo of one page.